# Troubleshooting: a Claude API key won't turn back on

**Applies to:** the Enable API Key endpoint of the Claude API's beta organization API, `POST /v1/organizations/api_keys/{api_key_id}/enable`.

**Symptom:** you want a key working again, and the call to enable it does not get you there.

**Check the key's state.** Only a disabled key is a candidate. Once a key has been archived or has expired, it can't be turned back on, so repeating the request is not a remedy.

**Check the kind of key.** For an Admin API key that is disabled, the endpoint is the wrong tool. Such a key can be switched on again in the Console alone.

**Read the error code in the body.** When the call returns an error that is specific to this endpoint, the identifying code is the value of `error.details.error_code` in the response body. Four codes exist, spread over two HTTP statuses:

| `error.details.error_code` | HTTP status |
|---|---|
| `org_api_key_limit_exceeded` | 400 |
| `workspace_api_key_limit_exceeded` | 400 |
| `api_key_requester_unconfirmed` | 403 |
| `sandbox_egress_restricted` | 403 |

Each status is shared by two codes, which means the status number does not identify the failure. A log line that says only "400" leaves open whether the organization-level code or the workspace-level code was returned, and "403" is equally ambiguous between its pair. Record the `error_code` value along with the status.

**None of the four codes matches.** Like any Claude API method, Enable API Key can also return the general HTTP errors of the Claude API, so a failure need not carry one of the codes in the table.